**"Use connect tokens for this tunnel" on an exposed cluster or host**

"Use connect tokens for this tunnel," or a **Beta token**, on a compromised Claude Enterprise MCP tunnel's page matters when a cluster or host could also be exposed. With both conditions met, check each tunnel after archiving and before continuing the response. A tunnel on a release before 3.0.0 is handled differently: ask your Anthropic account team for the check, and don't revoke any certificate until then.